**The `org:admin` scope on Claude API Federation endpoints**

The `org:admin` scope is the OAuth scope that every Federation endpoint in the Claude API requires. These endpoints manage workload identity federation, and the requirement covers all three groups: federation issuers, federation rules and federation rule workspaces. A request must carry an OAuth access token that has this scope. Admin API keys are not accepted, and this applies to the `GET` endpoints as well as to the `POST` and `DELETE` ones.